**Which call takes what in Claude Managed Agents? I keep mixing up where the system prompt and model go (TypeScript).**

The agent's `name`, `model`, `system` prompt and `tools` all go to `client.beta.agents.create()`. That call produces a reusable, versioned agent. `client.beta.sessions.create()` then points at that existing agent by ID and adds an environment.

```ts
const agent = await client.beta.agents.create({
  name: "Release Notes Writer",
  model: "claude-opus-5-6",
  system: "You summarize code changes.",
  tools: [{ type: "agent_toolset_20260401",
            default_config: { permission_policy: { type: "auto" } } }],
});

const session = await client.beta.sessions.create({
  agent: agent.id,
  environment_id: environmentId,
});
```

The order matters, since a session is meaningless without an agent to run. Because the agent is reusable, later sessions can refer to the same ID. A single session that needs different settings can use the `agent_with_overrides` form of the `agent` field.